Workspace Limited Developer, Workspace Developer, and Workspace Admin are the three Claude Platform workspace roles whose holders can create keys in their own workspace. Each role can create two key types there: personal keys and legacy workspace keys. This doesn't hold in the Claude Code workspace, which Anthropic creates automatically for an organization's Claude Code traffic. Claude Code mints a per-user API key in that workspace when the member signs in, and keys can't be created in it manually from the Claude Console.